**When organization members can lose Claude sign-in temporarily**

Members of an organization who aren't test users can be unable to sign in after a Claude Console OAuth app moves from **Limited to your organization** to being open to other people, until Anthropic gives approval. An app set to **Test users only** calls for a different action: adding the test users. Both values matter for the beta Claude sign-up from a connector, and both belong to **Who can link**, found on the app's **Settings** tab.